**Security team here. Where does company-wide policy for Claude Code go?**

Put it in managed settings, the layer of Claude Code configuration that the organization owns. Managed settings can be delivered three ways: through the admin console, through MDM, or as a `managed-settings.json` file.

The other settings files have narrower reach. `~/.claude/settings.json` and `.claude/settings.local.json` apply to one developer, and a committed `.claude/settings.json` applies to the people working in that single repo. A managed setting is also deterministic: Claude Code, the harness, applies it itself, whereas text in `CLAUDE.md` is read by the model, which may decide a guideline doesn't apply. Keep the enforced set small at the organization level too, since someone has to maintain every rule.